**Q: New Claude Code cloud sessions used to start quickly for me. I edited the setup script to download a tool with an API key, and now startup drags. What happened?**

Check whether your edit added `with-network-secrets`, the prefix that lets a setup script command use a network secret saved on the cloud environment. Ordinarily, Anthropic snapshots the filesystem after the setup script's first run, and later sessions start from that environment cache without running the script. A script that contains `with-network-secrets` is an exception: it can run again in each new session, so those sessions can take longer to start.

If the prefix isn't the cause, check the total runtime, because a setup that takes longer than roughly five minutes isn't cached at all.